**Briefing: How the Internal-Investigation Skill Answers "What About Missed Needles"**

**The concern.** An attorney who hands over a large document batch may worry that a significant item, a needle in the haystack, will go unnoticed. The internal-investigation skill in the employment-legal plugin of Anthropic's claude-for-legal GitHub repository addresses this worry directly.

**A low threshold.** Seven documented pull criteria are applied to every batch, and meeting any one is enough for a document to be surfaced into the investigation log. The seventh is different: a document that accounts mentioned but that has not yet been seen produces an evidentiary gap instead. The skill sets these criteria to pull slightly aggressively on purpose, preferring a false positive to a missed significant item.

**No document goes unrecorded.** Each reviewed document ends up as either `surfaced`, which adds a log entry, or `reviewed-nothing-significant`, which leaves a one-line description in documents-reviewed.yaml.

**Visible numbers.** After each batch, Claude is told to report the counts of documents reviewed, surfaced and logged as nothing significant, along with the number of new evidentiary gaps. Every surfaced item is listed with a one-line description and the criterion that triggered it. The skill presents this report as its answer on missed needles: the criteria are documented, the surface ratio is visible, and the attorney can review the full document log at any time.

**Why negative answers carry weight.** According to the skill, "I have not seen any document on [topic] in the [N] documents reviewed" means something only because every reviewed document is logged. Factual queries such as "what did X say about Y" use a similar formula. Claude is to answer from log entries with entry IDs cited, and when nothing is there, to say it has seen no information on the topic, state how many entries were reviewed, and note that this may be worth flagging as a gap.